Subtitle translations from a Java service began to break once the team moved to Claude Sonnet 5. The code reads the first piece of each response as the translation, and that piece is sometimes not the translation at all. Longer scenes also end early.

Both symptoms fit one cause. Claude 5 and later models and Claude Mythos Preview have thinking on when the `thinking` parameter is omitted, so a response can start with `thinking` blocks. Two changes address it.

First, select content blocks by their `type` rather than by position, so that a leading `thinking` block is never mistaken for the subtitle text. Second, leave room for thinking in the output limit, which covers thinking and response text together. That limit is `max_tokens` in the Claude API, `maxTokens` in the Java and PHP SDKs, and `MaxTokens` in C# and Go.